Every night a newspaper's tooling team checks its plugin repository. Now and then the job fails though nobody changed a file, and it passes when rerun by hand.

The job uses marketplace validation in the Plugins API for Claude Enterprise organizations (`validate_repository` or `validate_archive`), which reports problems as codes in its report. Eight codes mark transient conditions, where the same request might succeed later. A Python set of them lets the job decide when to try again:

```python
TRANSIENT = {
    "marketplace_host_rate_limited",
    "marketplace_host_server_error",
    "marketplace_host_timeout",
    "marketplace_host_unreachable",
    "marketplace_repo_access_denied",
    "marketplace_sync_transient_fetch_budget_exhausted",
    "marketplace_validate_network_error",
    "marketplace_validate_deadline_exceeded",  # usually transient
}
```

The last code, reported when validation did not finish within 120 seconds, is only usually transient, so it can repeat. Retries count toward the limit of 10 validations a minute per organization across both endpoints.